**Keeping Claude Haiku 5.5 prompts under 100,000 tokens with threshold compaction**

Anthropic cut cost per request by 70% in a test with 10,000-token turns by compacting at 90,000 tokens instead of the default 150,000. The gain comes from Claude Haiku 5.5 pricing on the Messages API, where a prompt over 100,000 tokens makes all tokens in the request 5 times as expensive. To choose a value, subtract the prompt's largest growth between requests from 100,000 and go slightly lower. That number goes in the `trigger` setting of compaction at a token threshold.